Priya's dashboard crashed the first time it displayed a freshly created credential store for her agents: her date parser choked on an empty value in one column. She also wants to know what format the other dates arrive in.

The culprit is `archived_at` in the `BetaManagedAgentsVault` object, returned by `POST /v1/vaults` in the Claude API's Managed Agents beta (a vault stores credentials agents use during sessions). The field gives the date-time when the vault was archived and is null when the vault is not archived, which is what the example response for a new vault shows. Priya's code has to handle null there. `created_at` and `updated_at` are RFC 3339 timestamps:

```json
{
  "archived_at": null,
  "created_at": "2026-03-15T10:00:00Z",
  "updated_at": "2026-03-15T10:00:00Z"
}
```